**Single or double quotes around an exclamation mark item**

Conditions in a Claude Approvals policy file are themselves wrapped in double quotes, and an exclamation mark item written within one takes single quotes. Anywhere outside a condition, the same kind of item takes double quotes. If either is left bare, Approvals refuses the file. This is the quoting rule for `!` items in `.claude/approvals.yml`, the file that sets who has to approve a pull request.